`nonce` comes with one limit and one obligation in signing in with Claude (beta). The limit is length: the random value that an app puts in its authorization request can be up to 512 characters. The obligation applies after sign-in, when `auth.claude.com` returns the value in the ID token and the app has to check it. Sending the parameter is recommended but not required, and the check applies whenever the app did send one.